**We disabled a model org-wide, but a group with its own connection policy can still use it in Claude Desktop 3P. Why?**

Most likely no entry matches the model ID that the group's policy uses. In the Enterprise Admin Console, the organization-wide **Disabled models** list also applies to a permission policy with its own connection, but a model is turned off only when an entry of the list matches its model ID. For each model in that policy that should be off, check for a matching entry. Without one, the group can still use the model.

Policies can only tighten this setting. A policy can turn off more models in Claude Desktop, but it can't remove an entry from the organization-wide list.